OpenTelemetry's GenAI semantic conventions are where the Claude API and the Anthropic SDK take their span attributes from. A span is one step in a trace, such as a model request or a tool use. Because both the API and the SDK draw on these conventions, an observability platform can recognize their spans with no additional setup, provided that the platform itself supports the conventions.